**Where exactly do people get offered Continue with Claude for my connector, and does my server need to know which place they came from?**

Claude shows the dialog box with **Continue with Claude** when a person adds your connector from the Connectors Directory or from a chat suggestion. Your server doesn't have to tell these apart. Claude sends your authorization server the same request from every place that displays the dialog box, so one implementation handles all of them and you write no branch per entry point. The sign-up flow belongs to signing in with Claude, a Beta Service whose parameters and behavior can change during the beta.